Making agents effective, and making engineers comfortable with letting them work on source code, depends heavily on test automation, according to Spotify's Niklas Gustavsson, who said the company continues to improve its own for that reason. Agents at Spotify rely today on verification that was built before they arrived. It was strengthened when automated pull requests began and owning teams could no longer count on seeing most of them before they landed, a consequence of Spotify's decision to auto-merge those changes.